Writers using a screenplay feedback tool watch Claude's notes stream in while they wait for the full critique. A candidate change finishes the critique sooner, yet testers complain that the screen stays blank longer at the start.

Two different waits are involved in this Claude API application. Time to last token (TTLT) covers the full task, including every model call and tool run. Time to first output (TTFT) runs until the first text or tool call appears, after any thinking. A change can improve one and worsen the other. Here the whole task is being shortened, and first visible output is a second wait that users watch. Unless the tool's owner sets a worst acceptable value for it, the assumed limit is no worse than today, which this candidate breaks. The report shows what relaxing the limit would buy, and the owner decides.